**Skill Creation Process**

The "Skill Creation Process" is the sequence of steps that the skill-creator skill gives Claude for creating a skill, a package that extends Claude's capabilities. The instruction is to follow the process in order and to skip steps only if there is a clear reason why they are not applicable. The original text of skill-creator is kept in the skill-development skill of the plugin-dev plugin, in the anthropics/claude-plugins-official repository on GitHub.